attribution-brand-cannibalization is a skill in Attribution PPC & Organic - Automations.app, a plugin on the Claude marketplace made up of read-only skills. It is meant for cases where the overlap between brand PPC (pay-per-click ads) and organic search is the main task. The skill separates brand paid search intent from organic search intent, relying on approved query classification and aggregated keyword reports, and it preserves unknown query buckets.